**Why a Claude Code prompt waits after startup or `/clear`**

A prompt submitted right after opening a Claude Code terminal session, or right after `/clear` in one, may not go out immediately. Claude Code is letting the synchronous `SessionStart` hooks finish so their context reaches Claude along with it. The `Esc` key returns the waiting prompt to the input. This wait does not guarantee context from every plugin, because hooks from a plugin that completes loading only after session start can miss the prompt.